To have Google Analytics 4, Search Console or Tag Manager read alongside paid-search work in Claude, a user must first connect them. Once they are connected, Adspirer's plugin can read them, in addition to its main job of running Google Ads and Microsoft Advertising search campaigns. The plugin with this capability is Adspirer Search Ads.